**Writing a response parser for Claude Haiku 5.5, and I'm new to this. Which kinds of content can show up if I send `"disabled"`?**

Two kinds: text and tool calls. When a Messages API request to Claude Haiku 5.5 (`claude-haiku-5-5`) sets `thinking.type` to `"disabled"`, the model does no thinking at any point in the turn, so your parser has no reasoning to handle. In the Anthropic Python SDK, the setting looks like this:

```python
thinking={"type": "disabled"}
```

Claude Haiku 5.5 accepts it at `high` effort or lower. Don't assume that the value carries over to every model. Claude Sonnet 5.5 takes `"between_tools"` in its place, and under that value progress updates still come back as thinking blocks.